**Chat, then Claude Cowork, then Claude Code**

Teaching pilot participants to use Claude took a three-step course at one retail services company. It opened with a 101 orientation on chat, moved to a 201 module on using Claude Cowork for multi-source workflows, and finished with a 301 module on Claude Code. This curriculum served the Advantage Solutions pilot, and the AI transformation firm Tenex helped design it.